**My threaded chat is getting long. I assumed I could just set `compaction` on the next request. No?**

No. Message Threads (beta) on the Claude Messages API doesn't support compaction, and that includes compaction on demand. A request with `thread` returns a 400 when it sets the `compaction` parameter, and also when it sends a `compaction` block with the `compact-2026-09-04` beta header.

Because a thread is append-only, its earlier turns can't be swapped for a summary. Start over from a summary instead. Produce it in your own code, put it in an ordinary message, and send that in a new request with `"thread": {"type": "create"}`, your `system` and `tools`, and the `message-threads-2026-08-12` header. Continue from the new response's `id` afterwards.